Ports 4001 and 4002 are the fallback values in the multi-client example of the Zoom plugin's rivet-sdk skill, where two Zoom Rivet clients run in one app and each listens on its own port. Port 4001 goes to `ChatbotClient` through `port: CHATBOT_PORT`, and 4002 goes to `TeamChatClient` through `port: TEAMCHAT_PORT`. A deployment overrides them with environment variables. The chatbot value is read as follows:

```javascript
Number(process.env.RIVET_CHATBOT_PORT || 4001)
```

The Team Chat value is read the same way from `RIVET_TEAMCHAT_PORT`.